After you upload an invoice-formatting Skill through the Skills API (`/v1/skills` endpoints), it will be missing from claude.ai, and Claude Code will not pick it up either. To use it in all three places, upload it to claude.ai as a zip file, place its directory in a Claude Code Skills folder such as `.claude/skills/`, and keep the API upload. You then maintain each of those copies on its own. This is the cross-surface availability limit of Agent Skills: custom Skills do not sync between surfaces.